A nonprofit's grant-proposal drafter runs on the Claude API, and its test script throws away any draft that stops partway through the budget narrative. The developer reasons that a half-finished proposal is not worth scoring. A colleague prefers to keep those drafts and mark them as failures.

Neither choice suits an eval, meaning a scored set of test cases. A response cut off at the `max_tokens` limit did produce output, so the runner (the code that executes each case) still writes it as a row in `results.jsonl`. The row records the response's `stop_reason` and carries `status: truncated`.

With that marking, the clipped proposals are counted and shown in the report, so the team can see how many there were. They are not averaged into the score as wrong answers.